**Q: The Background Remover plugin for Claude is just one component, right?**

No, it has two. The Claude marketplace listing for Background Remover shows both under "What's included." The first is Megascenes Background Remover, which connects to megascenes.com. The second is named `background-remover`, and it is described as being for use whenever a person asks to have the background of a photo or image removed, or asks for a cutout or a transparent PNG of a subject. The names are easy to confuse, but Megascenes Background Remover is the one listed as connecting to megascenes.com, and `background-remover` is the other.